**Parent org key plus `organization_ids[]` filter, and no copied sign-ins come back from the Activity Feed. Why?**

The key decides this, not the filter. In the Compliance API Activity Feed, copies are the per-organization entries recorded for sign-ins, sign-outs, and some setting changes. A key restricted to one organization returns that organization's copies. A key for the parent organization never returns them, with or without `organization_ids[]`.

To read the original activities with the parent key, drop the filter:

```bash
curl --fail-with-body -sS \
  "https://api.anthropic.com/v1/compliance/activities?limit=100" \
  -H "x-api-key: $ANTHROPIC_COMPLIANCE_ACCESS_KEY" \
  -H "anthropic-version: 2026-10-21"
```

If you want the copies themselves, send the request with the single-organization key.